The New Relic connector for Claude offers two ways to query New Relic data. A user who already writes NRQL, New Relic's query language, can run NRQL queries through the connector directly. A user who would rather not write the query can ask the question in plain language and let Claude turn it into NRQL. Both options appear in the connector's Claude marketplace listing, under what users can do with it.